**Q: I set `allowManagedMcpServersOnly` to `true` in the Enterprise Admin Console's Claude Code JSON and nothing else. I thought that alone locked down MCP servers, but nothing changed.**

On its own it doesn't apply. Claude Code honors `allowManagedMcpServersOnly: true` from the JSON on the **Claude Code** page only together with an `allowedMcpServers` list:

```json
{
  "allowManagedMcpServersOnly": true,
  "allowedMcpServers": [
    { "serverCommand": ["node", "/opt/example/mcp-server.js"] }
  ]
}
```

The other MCP settings that Claude Code applies from this JSON are `deniedMcpServers` and `disabledMcpjsonServers`. Each of them takes a list, as `allowedMcpServers` does. If **Allowed plugin MCP servers** is filled in on the **Connectors** page, Claude Code ignores the `allowedMcpServers` list in your JSON.